Anthropic's data use policies describe how content and metadata from Claude Platform on AWS are processed and stored. Content here means things like prompts and outputs, which Anthropic processes and stores on AWS infrastructure. One exception depends on workspace age: if a workspace was created before September 18, 2026, 00:00 UTC, Anthropic might process and store its content outside AWS.